**`/api/v1/dashboard` (Datadog API)**

`GET /api/v1/dashboard` lists Datadog dashboards as lightweight summaries under `dashboards[]`. Adding an ID, as in `GET /api/v1/dashboard/{id}`, returns the full dashboard JSON, including `widgets[]` with their queries. `POST /api/v1/dashboard` creates a dashboard from a body of this shape:

```
{"title","layout_type":"ordered"|"free","widgets":[...]}
```

According to the datadog-api skill in Anthropic's claude-tag-plugins repository, a dashboard ID is a short alpha string such as `abc-def-ghi`. It can be seen in the URL and is not the title.